The Eulerian Marketing Platform MCP, an integration on the Claude marketplace that connects Claude to a Eulerian Technologies account, includes support for Eulerian's Data Warehouse, known as EDW. Its listing names three actions that Claude can take: launch, schedule and monitor. Those actions apply to EDW jobs and to templated data exports.